**I assumed Resumable Messages only works on Anthropic's own Claude API. We deploy through a cloud provider, so are we out of luck?**

No. Resumable Messages (beta header `resumption-2026-10-08`) is in beta on all of these platforms:

- Claude API
- Amazon Bedrock, both `bedrock-mantle` and `bedrock-runtime`, though not in AWS GovCloud (on `bedrock-runtime`, through InvokeModel only, not Converse)
- Claude Platform on AWS
- Claude Models on Google Cloud, both Anthropic managed and Google managed
- Microsoft Foundry

Two points apply on a cloud platform. Send the beta header in the way that platform accepts beta features. Also, the resumption token, which the follow-up request sends to continue a stopped turn, counts toward that platform's request size limit.